**Handoff memo: taking over our Linked billing app**

Priya, you own our Claude Platform OAuth app from Monday, so here is what the job covers. The app uses Linked billing, which is one of the two features that has a Claude button; sign-in is the other.

Start with the maturity of the service. Anthropic offers Claude Platform OAuth as a Beta Service, meaning prerelease software. Its behavior, parameters, and endpoints can all change while the beta lasts, and it might not be suitable for production use. Raise that point whenever someone asks for a launch commitment.

As the app's developer, you have four actions available:

1. **Add test users.** This is how a Linked billing app is tested. The QA team has asked to try ours, so adding them as test users is your first task.
2. **Publish the app.** We have not done this yet, and the decision is yours.
3. **Change the app.** A Linked billing app isn't fixed once it exists, and its developer can alter it.
4. **Delete the app.** Removal is also in the developer's hands, should we drop the project.

One item on the customer side needs your attention too. People who use an app with Linked billing see spend caps. Questions about those caps can come to us, and nobody on the support rota has learned about them so far. Please read up on spend caps yourself, then brief the rota so that they can assist customers who ask. Since behavior can shift during the beta, put a date on whatever notes you write.